Some browsers cannot reach the system's temporary directory, where the latest `ant` CLI places a file redirecting to the Claude Managed Agents session viewer. The one-time URL from `ant beta:sessions connect --web` survives that failure, so pasting it into a browser on the CLI's machine works within 2 minutes of printing. Otherwise press Ctrl+C and get a new URL by rerunning with `--no-browser`. The last fallback is Ctrl+C and the terminal view, without `--web`; a machine with no browser goes straight there. The browser reports this problem with an error such as "File not found" or `ERR_FILE_NOT_FOUND`.